A car-rental company's Java backend starts one agent job per branch to summarize fleet damage. The team currently prefixes every filename with a job number and filters the names by hand to work out which files belong to which job.

The Files API can do that filtering for Claude Managed Agents (beta). `GET /v1/files` accepts a `scope_id` filter whose value is a session ID such as `sesn_abc123`, and it lists the files scoped to that session. Each listed file exposes an `id` and a `filename`.

In the Java SDK the filter is spelled `scopeId`, and the call is `client.beta().files().list()`. PHP uses `scopeID`, while C# and Go use `ScopeID`. Whatever the language, filtering by scope requires the `managed-agents-2026-04-01` beta header, which the list request must pass explicitly.